A game studio exposes its build-status server to Claude using its own certificate authority (CA). Setup has refused that CA, a new one is needed, and the engineer isn't sure what order to do things in.

The product is MCP tunnels in Claude Enterprise, and the message is `the CA that you supply is not usable`. The path for a new CA depends on the case:

- **The CA can't issue a server certificate for its full 90 days:** Follow the procedure to replace your own CA. If it's the CA in use, revoke nothing at this point, since revoking makes requests fail immediately on installs that use it.
- **Any other case:** Add the new CA to the tunnel before supplying it to setup.

On a first install, he repeats **Your own CA** in the Helm or Docker Compose certificate setup with the new CA.